Long refactoring sessions are normal for Grace, a mobile developer on a claude.ai Max plan, and she keeps guessing how much of her allowance is left. She wants the number in view while she works in Claude Code.

A Claude Code status line can show it. The status line is a bar at the bottom of Claude Code that runs her script, passes it JSON session data on stdin, and displays what it prints. The `rate_limits` object in that JSON carries claude.ai subscription rate limit usage, or spend against a Claude apps gateway spend limit. It is present only for Pro, Max, and Ultra subscribers, or behind a gateway with spend limits, and only after the first API response.

```python
import json, sys

data = json.load(sys.stdin)
rate = data.get('rate_limits', {})
five_h = rate.get('five_hour', {}).get('used_percentage')
if five_h is not None:
    print(f"5h: {five_h:.0f}%")
```